**Agent fixed, sessions updated. Anything else still pointing at the old setup?**

*I've handled the risk detection flag on our self-hosted Claude Managed Agents agent: changed the agent and went through every existing session. It feels done, but I've been burned by leftover references before.*

One more place needs checking: anything that pins the agent's old version, meaning it is set to use that specific version. Two kinds of things can do this, coordinators and clients. If any of yours pin the version from before the fix, update them as well.

This belongs to the last step of investigating a flagged agent. The full cleanup is to interrupt running sessions, update the tools of each session or archive it, and update the coordinators and clients that pin the old version.